**Q: We're on Claude Opus 4.6 with the 1M-token window and our agent runs never come near the limit. So context management is a non-issue for us, yes?**

Fitting in the window solves the hard limit, not recall. Context rot is the decline in a model's ability to accurately recall information as the number of tokens in its context grows. It shows up in long agent runs that fit inside the 1M-token window of Claude Opus 4.6 or Claude Sonnet 4.6: details buried deep in the history get recalled less well as the window fills, even though the text is technically still there.

The Claude Cookbook's context engineering notebook (March 20, 2026) made this point about a baseline run that ended at 335,279 tokens, roughly a third of 1M. Compaction, tool-result clearing and memory are the three strategies it compares for keeping context efficient.